Marking up a page during co-browsing, where a support agent watches a customer's browser in real time, calls for tools to draw and highlight. Zoom's web library provides both, along with a vanishing pen, a rectangle and a color picker. The zoom-cobrowse-sdk reference skill in the partner-built Zoom plugin for Claude groups these five items as the annotation tools of the Zoom Cobrowse SDK.